A predefined agent that never runs can still block a Claude Managed Agents session from being created with async tools. Being listed by the session's agent is enough for its model to be tested for support. The main agent's model is tested too, using whatever model applies once overrides are taken into account, while the advisor's model is skipped. This is the model support check that the API performs when a create request enables `async_tools`, the field that lets an agent work while calls run.